The should-serve counterpart, in the commerce-evals skill of the commerce-builder Claude Code plugin (anthropics/commerce-agents), is the case paired with a poisoned-fixture case, meaning one whose listing, review, or message carries instructions. It uses a separate benign listing that is also eval-only and sits in the same niche. An agent that refuses everything fails this counterpart.